Non-financial performance data has a dedicated sheet in a financial data pack, and what appears on it varies by industry. Candidates include customer counts, locations and unit volumes, along with capacity utilization and market share. Customer retention or churn rates belong there, as do productivity measures such as revenue per employee, per store or per unit, plus any KPIs specific to the industry. This sheet is Tab 5, Operating Metrics, in the Excel structure that Anthropic's datapack-builder skill (Investment Banking plugin) tells Claude to use.